**Q: First time running the entity-compliance skill. Where does it get our list of entities, and can I start over later if the tracker gets messy?**

Mode 1, called Initialise, handles both cases. In Anthropic's claude-for-legal corporate-legal plugin, this mode runs when no tracker exists yet, or when you pass `--rebuild` to regenerate the tracker from scratch.

Its first step is to read the entity table under the `## Entity Management` heading in your practice profile:

```
~/.claude/plugins/config/claude-for-legal/corporate-legal/CLAUDE.md
```

If that table was populated from the org chart you uploaded at cold-start (the plugin's first-run setup interview), the skill has Claude use it directly. If the table isn't populated, Claude is told to ask you either to run the cold-start module or to provide the entity list yourself.